A warehouse software company uses Claude behind the scenes to sort incoming damage reports into fixed categories. Customers' staff see only the resulting label and have no way to give the model instructions. The developer wonders whether the usual process for offering zero data retention (ZDR) to customers fits this product.

Claude Platform treats this as a special case. End users are people outside your company who use your product or service. When they can't direct or prompt the model, classify each offering in your product. If the Anthropic account team confirms that all you have are non-promptable offerings, the Platform Zero Data Retention terms aren't needed for those offerings.

The developer should bring three more questions to the account team: how the ZDR eligibility check applies, how to separate traffic, and how many user profiles the company needs.